Awaiting `finalMessage()` on a stream from the Anthropic TypeScript SDK yields the complete `Anthropic.Message` object, so a streamed Claude API call still ends with the whole message in hand. The method handles completion, error and abort states internally. For that reason, do not wrap `.on()` events in `new Promise()` to detect the end of the stream.

```typescript
const stream = client.messages.stream({
  model: "claude-opus-5-6",
  max_tokens: 64000,
  messages: [{ role: "user", content: "Hello" }],
});

const finalMessage = await stream.finalMessage();
console.log(`Tokens used: ${finalMessage.usage.output_tokens}`);
```